**Blocked shell commands** is a Claude for Government setting in the Claude Code category of the **Config** page. It takes command names, such as `curl` or `ssh`, and Claude Code applies them as deny rules for its Bash and PowerShell tools. The default is none blocked. While Claude Code is in early access, the category that holds this setting appears once the agency has access.